Regular feedback on one's own instruction, arriving at a time of one's choosing, is something a teacher can arrange with Claude. The teacher picks the schedule, and on that schedule Claude examines the lesson taught that day and coaches the teacher on it. Anthropic provides this scheduled analysis and coaching as a capability of Claude for Teachers, which is free for verified US K-12 educators.